**Q: We already accept incoming connections from `160.79.104.0/21` for our MCP server. Since `160.79.104.0/23` is inside it, am I done for calling the Claude API too?**

Not if your network restricts outgoing traffic. The overlap is real and deliberate: Anthropic's inbound range `160.79.104.0/23` sits within its outbound range `160.79.104.0/21`. A firewall rule, however, works for one direction only. Your current rule lets Anthropic connect to you from the `/21`. Calling the Claude API is the reverse, with your network connecting to Anthropic, so it needs its own rule for the inbound addresses: `160.79.104.0/23` and `153.61.224.0/22` for IPv4, and `2607:6bc0::/48` for IPv6. Those inbound addresses don't apply to API requests on Claude Platform on AWS or Claude Models on Google Cloud (Anthropic managed).